Jonas, a junior developer at a freight company, pushes a small commit to his pull request. The new security review lists nothing about the line flagged yesterday, yet the check is still red. He wonders whether something is stuck.

Claude Security pull request reviews in GitHub Actions carry some findings forward. A finding that an earlier run commented can still count, at its earlier severity, in a later run that neither reports it again nor finds it fixed. Silence from the new run therefore does not clear it. The finding stops counting this way when the commented lines change and their code leaves the diff.

Jonas also asks whether old bugs near his change could be the cause. By themselves they cannot: flaws that the review's AI agents judge older than the pull request do not fail the job on their own.